The prototype of a bus-timetable checking agent runs well on a transit consultancy's test box, and someone proposes leaving those containers running and handing the address to clients.

That box runs the Docker Compose stack for self-hosted Claude Managed Agents, which is a development setup and not for production. It serves plain HTTP, and by default it publishes port 8400 only on the Docker host's loopback address, `127.0.0.1`. It suits building the agent and trying out sessions on a single machine.

For the client-facing deployment, Anthropic recommends the two Helm charts that come with the release, deployed on Kubernetes. The consultancy can keep Compose for day-to-day work on the timetable agent and plan the launch around the charts.